"Setup complete" appears on a food-truck owner's onboarding screen the moment the backend call returns without an error. An hour later the menu assistant cannot read her point-of-sale data, because the token she pasted had a typo.

The backend creates a Claude Managed Agents (beta) session whose agent uses a Model Context Protocol (MCP) server for external tools. Session creation validates neither MCP connectivity nor the credentials in the attached vault, so success says nothing about either. What it checks is each declared server's host against the environment's networking, and it also fails when the organization has turned off the MCP connector.

The developer should watch the session's events. An unreachable server or a rejected credential produces a `session.error` event that carries a `retry_status` and the affected server's `mcp_server_name` (Java and PHP: `mcpServerName`; C#: `McpServerName`; Go: `MCPServerName`). The onboarding screen can use that name to flag the broken integration.